Budgeting server space for a ferry operator's timetable assistant, an engineer needs to know which pieces of the link to Claude she hosts and which pieces someone else runs.

With MCP tunnels on Claude Platform (research preview, access on request), three things live inside her network:

- **cloudflared**, Cloudflare's open-source connector, which dials out.
- **The proxy**, Anthropic's routing component.
- **The upstream MCP server**, here the timetable's MCP (Model Context Protocol) server that the proxy routes to.

Two things sit outside it. One is the Anthropic back end, which sends the MCP requests. The other is the tunnel edge, the servers on the Cloudflare network that cloudflared connects to. She plans hosting for the first three only. If she chooses programmatic access for credentials, a setup component also runs alongside the proxy and cloudflared to provision them.